# Troubleshooting: four Claude Code cloud session messages

A cloud session is a Claude Code session running on cloud infrastructure. Each entry starts with the text you see.

**`Session creation failed`, or a stall at provisioning**
Claude Code could not allocate a VM for the new session. Look for cloud session incidents at status.claude.com. Capacity is provisioned on demand, so retry after a minute. Also confirm that your GitHub connection can reach the repository.

**"Your new session couldn't start"**
Your prompt is back in the box you sent it from. If the connection was lost, check your internet connection along with any VPN or proxy, then send the prompt again. If it was a server error, wait a moment before resending, and check status.claude.com if the notice reappears.

**"Can't rewind to this message"**
This appears when you use **Rewind to here** on any message except the newest, in a session that runs on a self-hosted runner (one on your organization's own infrastructure) with Claude Code before v2.1.246. Ask whoever runs your organization's runners to upgrade them.

**`Couldn't load cloud sessions`**
The session picker can show this when you run `claude --teleport`, a command for moving work between the cloud and your terminal, without a session ID. It points to a sign-in problem: you authenticate with an API key or a Console sign-in, or your stored account details are stale. Before v2.1.328, the wording was `Couldn't load Claude Code sessions` or `Error loading Claude Code sessions`. Sign in with your claude.ai account, then retry:

```bash
claude auth login
claude --teleport
```